Rafael is adding outgoing notifications to an MCP server that wraps a ticketing system. Each upstream event already has an identifier, so he copies it into the message ID header and calls that done.

The MCP Events extension (SEP-3415, created 2026-10-05, status Final) forbids this shortcut: the `webhook-id` header MUST NOT be derived from `eventId`. An `eventId` comes from the upstream system, may not be header-safe, and is shared by every subscription the event matches.

Rafael's server generates `webhook-id` itself, as a high-entropy value made only of ASCII letters, digits, `_` and `-`. It is unique per message, meaning one event on one subscription or one control envelope (a non-event body such as `gap`, `terminated` or `verification`). Retries of a message reuse the same value. Control envelopes use the form `msg_<type>_<random>`.